**Before shipping a hand-written agent**

A demo agent on the Claude API works when every response either calls a tool or delivers the answer. Real traffic calls for two additions to a loop with thinking. First, bound the number of requests in a turn, where a turn is the series of requests that answers one user question. Second, decide what the program does when a response ends for some reason besides a tool call, `max_tokens` being one example. The field that carries that reason is `stop_reason`.